Switching a Claude conversation's prompt cache from the 5-minute duration to the 1-hour duration partway through triggers a one-time re-write of the entire prompt. Anthropic tested this on Claude Opus 5.5 with a 100,000-token conversation that was already cached at 5 minutes. The first turn added at 1 hour cost $0.80 USD, whereas a turn that read the existing cache cost $0.02 USD of input. For that reason, settle on a cache duration at the start of a conversation rather than changing it later.